**The reviewer needs to see the assignment**

Omar builds internal tools for a property management company. His Python script sends each drafted tenant notice to a reviewing Claude call, but it sends only the draft. The reviewer has no way to know the notice was supposed to mention the water shutoff hours.

The Claude Cookbook's evaluator-optimizer recipe (December 2024), in which one LLM call generates and another evaluates in a loop, avoids this gap. Its `evaluate(prompt, content, task)` function gives the evaluator both the original task and the candidate answer. It returns `(evaluation, feedback)`: the verdict from the `<evaluation>` tag and the explanation from the `<feedback>` tag. Here it is without its print statements:

```python
from util import extract_xml, llm_call

def evaluate(prompt: str, content: str, task: str) -> tuple[str, str]:
    full_prompt = f"{prompt}\nOriginal task: {task}\nContent to evaluate: {content}"
    response = llm_call(full_prompt)
    evaluation = extract_xml(response, "evaluation")
    feedback = extract_xml(response, "feedback")
    return evaluation, feedback
```

Omar passes the same `task` string he gave the generator.